**An eligible customer white-labels our Claude tool for its clients. Which requests get ZDR?**

*They use it in-house too. We also have other customers who didn't qualify at all.*

Only the in-house portion can get zero data retention (ZDR). If one of your customers (an "end customer") serves Claude to customers of its own, ZDR is limited to that end customer's internal use, so the white-labeled client traffic can't be included.

End customers who aren't eligible stay on standard data retention. For the models that your terms cover, split requests into two groups, for example with a workspace for each:

| End customers | Data retention for their requests |
| --- | --- |
| Eligible | ZDR |
| Not eligible | Standard |